**Connect token plus private key: the risk to an MCP tunnel**

A connect token and a certificate's private key, both taken from an organization's tunnel stack, give an intruder enough to stand in for that stack. The tunnel stack is what the organization runs in its clusters or hosts for a Claude Enterprise MCP tunnel. With those two items, the intruder can operate a proxy that Anthropic trusts and see the requests that the organization sends. Claude Enterprise's compromise response deals with this by shutting the affected tunnel down and replacing it.